Anthropic's example evaluation for ticket routing with Claude measures performance along two key metrics: accuracy, which comes from comparing Claude's predicted intent with the actual intent, and cost per classification, which is calculated from token usage. It can't run without test cases, so those have to be developed beforehand. The two metrics may not cover everything, and an application might need Claude assessed on other axes, depending on which factors are important to it.